**Q: My test expects a 201 after adding a member to a Workspace with the Claude API, since it creates something. Is that what success looks like?**

Expect HTTP 200 instead. A successful call to the Claude API's Create Workspace Member endpoint (`POST /v1/organizations/workspaces/{workspace_id}/members`) returns status 200 and a `WorkspaceMember` object. After adding a user as a workspace admin, the body looks like this:

```json
{
  "type": "workspace_member",
  "user_id": "user_01WxYzAbCdEfGhJkMnPqRsTu",
  "workspace_id": "wrkspc_01AbCdEfGhJkLmNpQrStUvWx",
  "workspace_role": "workspace_admin"
}
```

Your test can assert that `type` equals `"workspace_member"`, which is always its value for Workspace Members. The other three fields identify the user, the Workspace and the member's role.